`CMA_LIMITS__MAX_STREAMS_PER_SESSION` is the variable behind `limits.max_streams_per_session`, a limit on open client event streams in self-hosted Claude Managed Agents. The default is `64`. Each server keeps its own count, and the streams for a session and for that session's threads are added together. A client that tries to open one more stream at the limit receives a `429` error. Setting the value to `0` means that there is no limit.